Run 2 of the Claude Code Migration Kit, the C to Rust port of the tinyexpr expression parser, finished as a full port. It passed 11/11 translated integration tests, and a re-run of the original C smoke suite scored 4,930/4,930 with zero inherited failures. The ported code carried 23 TODO(port) markers and 1 BUG(port) marker, and the run notes report all of them as accounted for.